To learn which parameters a Model Context Protocol (MCP) tool accepts and which are mandatory, a Claude Code plugin developer runs `/mcp`. For `asana_create_task`, the example in the plugin-dev tool-usage reference, there are three string parameters, `name`, `notes` and `workspace`, each given a `type` and `description` under `properties`. Only two appear in the `required` array. Both `properties` and `required` sit in the `inputSchema` object, next to the tool's own `name` and `description`, and together this JSON is the tool's schema.

```json
"required": ["name", "workspace"]
```